Teams that configure Claude Tag through code, using scripts or a Terraform configuration that calls the Claude Tag API (beta, Claude Enterprise organizations only), often want those automated settings to hold. Manual edits made in claude.ai or Slack can pull Claude away from what the code set. The organization setting that limits such hand edits, and so helps the pipeline stay the main source of settings, is called Claude Tag read-only mode.